**GitHub MCP tools used in a CI status check**

`mcp__github__list_pull_requests`, `mcp__github__list_commits`, `mcp__github__pull_request_read` and `mcp__github__get_commit` are tools of the GitHub MCP server. MCP, the Model Context Protocol, is an open-source standard for AI-tool integrations. In the run recorded in the Claude Cookbook's Observability Agent notebook (September 12, 2025), these four tools answered the query below, sent through the cookbook's Python helper `send_query`. The agent called the two list tools first, then `mcp__github__pull_request_read` three times and `mcp__github__get_commit` once.

```python
result1 = await send_query("What's the current CI status for facebook/react?")
```